An engineer at a hotel chain is building a tool that lists Claude activity across the chain's brands. She signs in at `platform.claude.com`, searches for the top-level organization to create a credential there, and cannot find it.

Nothing is broken. A Claude Enterprise tenant has one parent organization, which centralizes identity, SSO and SCIM for the workload organizations beneath it. Those are called its linked organizations. The parent does not appear in Claude Console, and it carries no workloads, no Claude API keys and no Admin API keys.

For the Compliance API, a Claude Enterprise organization uses a Compliance Access Key, created in claude.ai **Organization settings** and not in Claude Console. The engineer asks a primary owner or organization owner to open **API** there. A new key covers one organization unless it is created at admin.claude.com, which matters for a tool spanning several brands.